**Why does self-hosted Claude Managed Agents want an SMTP server at all? I thought that was for agents to send mail as part of their tasks.**

The SMTP connection is for risk detection alerts to you. Risk detection emails you in two cases: when a daily check finds new high-risk sessions, and when it pauses an agent. Connecting your self-hosted server to an SMTP server is what lets those messages go out.

You need a release of self-hosted Claude Managed Agents that includes risk detection, so upgrade every server first, not just one of them. After that, set up email once on the server, and only then turn on risk detection for your agents.